# Troubleshooting: "refusing to start: this pod can still reach"

**Applies to:** self-hosted Claude Managed Agents on Kubernetes, where agent tools run in sandbox pods in the `cma` namespace.

**Symptom.** A sandbox doesn't start, and its `worker` container logs `refusing to start: this pod can still reach`, followed by an address.

**Meaning.** The sandbox ran its startup checks, which try to connect to addresses that should be blocked, and one connection succeeded. The cluster's API Service and cloud metadata services are tested whatever `egress.mode` is set in `cma-values.yaml`. The `closed` and `gateway` modes test further addresses.

**Diagnosis.** Read the logged address and work through the common causes.

1. *The network plugin isn't enforcing policies.* Enforcement has to cover the IP version of the logged address. If the log shows an IPv6 address such as `2606:4700:4700::1111`, confirm that the plugin enforces policies for IPv6 too. That address and `1.1.1.1` are the internet tests in `closed` and `gateway` modes, tried on TCP ports 53, 80 and 443.
2. *One of your rules opens the address.* Find the network policy or host firewall rule that allows it, and exclude sandboxes from that rule.
3. *The address is a DNS server on the node.* Turn off LocalDNS on Azure Kubernetes Service (AKS) or NodeLocal DNSCache, then bring any `gke.dns` value in `cma-values.yaml` in line with the new setup. On any cluster, a `closed` sandbox won't start while a node's DNS server is reachable.

**An easily misread case.** In `closed` mode only, the sandbox also tries TCP port 53 on the servers listed in the pod's `/etc/resolv.conf`. NodeLocal DNSCache can answer at that cluster DNS address as well, so a log line naming the cluster DNS address may still point to cause 3.